Curious about what happens after her request leaves the server, the developer of a knitting-pattern explainer writes down a guess: with Claude running on Azure, Microsoft operates the model and every record stays there. Both halves of the guess need correcting.

In Claude in Microsoft Foundry, the Hosted on Azure option is an Anthropic-operated service running on Azure infrastructure. Data from such a deployment falls into two groups:

- **Prompts and completions.** Anthropic processes them on Azure infrastructure and stores retained content there. Retained content includes content that Anthropic's safety systems flag for Anthropic to review.
- **Operational data with no prompts or completions in it.** This is stored on Anthropic's systems outside Azure. Safety classifier scores, identifiers, and usage and billing data are examples.

So a knitter's question and Claude's answer are processed on Azure, while the usage record for that call is kept outside it.